**`skill_id: "pptx"` in a Python request**

Setting `skill_id` to `pptx` inside `container` makes Anthropic's pre-built presentation skill available to Claude in the execution container. The Messages API call below uses Claude Opus 5.6, allows 16000 output tokens, and includes the code execution tool through which the skill runs. It sends no beta header.

```python
response = client.messages.create(
    model="claude-opus-5-6", max_tokens=16000,
    container={"skills": [{"type": "anthropic", "skill_id": "pptx", "version": "latest"}]},
    tools=[{"type": "code_execution_20260521", "name": "code_execution"}],
    messages=[{"role": "user", "content": "Create a 3-slide presentation on X"}],
)
```